Traditionally, an idea passes through two teams before anyone builds it: analysts turn it into formal requirements, and designers work from those requirements to reach a design. Organizations keep the phases apart for accountability, at the cost of speed and of information lost in the handoff. Doing both jobs in one prompted session, where Claude starts from the intent.md file that captures the request and outputs requirements and design together, is the alternative set out in the requirements and design play of Claude Academy's AI-native SDLC playbook.